Each morning Carlos, an account executive selling warehouse equipment, has a long list of businesses that visited the company site and time to chase only a few. He needs an order to work through.

The `daily-visitor-brief` skill in the Leadfeeder plugin for Claude builds a prioritised daily brief of website visitor companies from Leadfeeder. The ranking rests on two things: ICP fit, which is how well a company matches the ideal customer profile, and engagement signal. The result surfaces the high-intent accounts on the site. Carlos does not need to name the skill, since it is meant for everyday requests such as this one:

```
what should I work on today
```

Claude picks the skill from the wording, once the plugin is installed and Carlos has signed in with his own Leadfeeder account.